**Wrapping a long test command in its own tool**

An agent on the Claude API that starts a test suite from the shell can't get a "still running" answer for that call. Shell access through the bash tool is an Anthropic-schema client tool, a category whose calls can't be async and that also includes the text editor, memory and computer use tools. Slow commands belong in a custom tool, which the application may answer with `"status": "running"` and finish later:

```json
{
  "name": "run_tests",
  "description": "Run the test suite of one package. A run takes minutes.",
  "input_schema": {
    "type": "object",
    "properties": { "package": { "type": "string" } },
    "required": ["package"]
  }
}
```